**Which parts of a Claude Enterprise MCP tunnel need to be told about our outbound proxy?**

*All traffic leaving our network goes through an HTTP proxy on port 3128. I'm new to the tunnel stack and don't know which pieces to configure.*

Two pieces need it: the setup component and the tunnel client. Both can connect to Anthropic through your network's HTTP forward proxy, and both take its address from the `HTTPS_PROXY` environment variable. The value starts with `http://`, even though the variable's name contains "HTTPS":

```
http://proxy.example.corp:3128
```

With Helm, the variable goes into `values.yaml`. With Docker Compose, it goes into `docker-compose.yaml`. Replace the hostname and port with those of your own proxy.